An automated run produced a result that Lucas didn't expect, and he wants a record of the execution that he can inspect or feed to a script. He needs to know where that record is saved and what format it takes. His workflow uses the Claude Code base action from anthropics/claude-code-action, which runs Claude Code within GitHub workflows.

The base action uses a JSON streaming output format for its execution logs, which its CLAUDE.md lists as one of the key design patterns. The logs are written as JSON to this path:

```
/tmp/claude-execution-output.json
```

Lucas therefore looks for the file `claude-execution-output.json` in the `/tmp` directory. Since the contents are JSON, he can read them with a tool that parses JSON.